A handful of clean replies from Claude doesn't prove that a prompt will hold up for every input an app sends. A weather app on Claude Platform, for example, runs the same prompt each morning with a new forecast, and a few samples cover only some of those days. Judging the prompt across the full range of inputs requires testing it on the app's own cases and getting a number to base a decision on. That kind of test is called an eval.